An organization in Claude for Government is a group of users who share a pool of seats and a set of policies, and it has its own spend caps. It is the middle level of the hierarchy, below the tenant (the agency's overall deployment) and above individual users. Every organization keeps four things of its own: owners, members, seat assignments, and configuration.